# Code Review: A Python Harness That Re-renders Every Turn

This Python helper builds request pieces for a Claude API agent on Claude Fable 5.2. That model has preserved thinking: each `thinking` block's `signature` must match the `system`, `tools` and earlier messages that are sent back. The helper functions and `conv` are the application's own.

```python
def build_parts(conv):
    system = render_prompt(date=today(), cwd=conv.cwd)
    tools = build_tools(version=client_version())
    return system, tools, conv.messages
```

**Comment 1: render once.** `render_prompt` runs on every call. It should run when the conversation starts, with its bytes stored and resent unchanged through restarts, deploys, template updates and client upgrades.

**Comment 2: move the variable facts.** The date and working directory change per session or request, so they should leave `system` and stay out of the opening message. State them once in the first user turn, or in a `role: "system"` message after it, and append later changes as deltas.

**Comment 3: freeze the tool text.** `build_tools` writes a version string into tool descriptions. Descriptions and schemas must stay fixed for the conversation's life, and a version string, date, refreshed token or live listing inside a description counts as a re-render.

The revised code replays stored values and appends changes after a user message:

```python
def build_parts(conv):
    return conv.stored_system, conv.stored_tools, conv.messages

def announce_cwd_change(conv):
    conv.messages.append({
        "role": "system",
        "content": "Primary working directory: /repo/worktrees/x (was /repo)",
    })
```

**Comment 4: mind the rollout.** This patch alters what `system` and `tools` contain, and a fix that changes `system`, `tools` or the opening message is itself an edit. Conversations already in progress should keep the values from their last successful request.